Kwame, who buys software for a mid-sized architecture practice, reads about a Slack assistant that follows a whole channel's conversation. He has two practical questions: can his firm get it, and is the new behavior out yet?

The product is Claude Tag from Anthropic, which lets a team add Claude to a Slack channel. Anthropic states that Claude Tag is available for Claude Teams and Enterprise customers, so Kwame's first step is to check whether his firm is one of those.

On timing, the context update went live on the day it was announced, August 13, 2026, and Anthropic described it as available across Claude Tag. That update has Claude use context from across the channel, its memory and its standing instructions to decide when to act and when to stay out of the way.